The `allOf` keyword works in Claude structured outputs schemas with two exceptions, each of which returns a 400 error. The first is conflict among its schemas, for example different `type` values. The second is a list of two or more schemas in which one directly contains `$ref`, `anyOf`, or another `allOf`. JSON outputs and strict tool use share both exceptions, and some rules differ on Claude 5.5 and earlier models. This fragment shows the first exception:

```json
{ "allOf": [{ "type": "string" }, { "type": "integer" }] }
```